**How does the vector database decide which chunk is "closest" to a question? Formula, please.**

It uses cosine similarity, which measures the cosine of the angle between two vectors. In a retrieval-augmented generation (RAG) pipeline for Claude, the two vectors are embeddings: one for the user's query and one for a stored document chunk. The calculation uses the dot product:

```
cos(a) = (A · B) / (||A|| · ||B||)
```

Here `A` and `B` are the two vectors, `a` is the angle between them, `A · B` is their dot product, and `||A||` and `||B||` are their magnitudes. A result close to 1 means the two embeddings are very similar. The chunk whose embedding scores highest against the query is the best match to include in Claude's prompt.